Pydantic's `BaseModel` is the input validation mechanism that the Python MCP quality checklist in Anthropic's mcp-builder skill requires for all tools. Parameters are declared with `Field()` definitions, and each field must have an explicit type, a description and constraints. Because the models handle validation, no manual validation is needed. The guide's example model shows the shape:

```python
class ServiceToolInput(BaseModel):
    '''Input model for service tool operation.'''
    param1: str = Field(..., description="First parameter description (e.g., 'user123', 'project-abc')", min_length=1, max_length=100)
```